**`order_by` on List User Activity**

`order_by` names the sort field for the beta Claude API endpoint `GET /v1/organizations/analytics/users` (Claude Enterprise, `read:analytics` scope) and defaults to `email_address`. It also accepts `last_activity_date` (only with `starting_date`), `web_search_count`, and selected metrics under `chat_metrics`, `claude_code_metrics.core_metrics`, `cowork_metrics`, `design_metrics`, `office_metrics` (excel, outlook, powerpoint, word) and, where Chat and Cowork unified is available, `chat_cowork_unified_metrics`. An unsupported value returns 400, as does sending `email_address` together with `group_by[]`.

```http
GET /v1/organizations/analytics/users?date=2026-03-02&order_by=claude_code_metrics.core_metrics.commit_count
```